**Valid values for `effort` in a Managed Agents model object? String or object?**

Both forms work. Inside the `model` object of a Claude Managed Agents agent (the stored configuration that sessions run from), `effort` accepts a level string or an object. The level strings are `low`, `medium`, `high`, `xhigh` and `max`.

String form:

```json
{"id": "claude-opus-5-6", "effort": "high"}
```

Object form:

```json
{"id": "claude-opus-5-6", "effort": {"type": "high"}}
```

Each of these asks for `high` effort on `claude-opus-5-6`. Whichever one you send, the response to an agent create or update call reports `effort` in the object form, so expect `{"type": "high"}` when you read that response.